**Q: Saw a stop reason I don't recognize in the logs: `schema_enforcement_failed`. HTTP status was 200. Meaning?**

Claude Opus 5.6 and Claude Sonnet 5.6 return that `stop_reason` when you asked for structured output (a JSON schema in `output_config.format`, or tools with `strict: true`) and the output never matched the schema. The 200 status does not mean you have a usable result, and the request is still billed.

Throw the whole response away. Its `content` can be empty, any JSON in it can be cut short, and tool calls inside it must not be executed. Amazon Bedrock signals the same failure differently, with a 400 or an `error` event on a stream.